`S2_TASK` is the follow-up prompt in the memory demo of the Claude Cookbook context engineering notebook (Python), which uses the Claude API memory tool `memory_20250818`. It asks for a synthesis of eight model organisms, and its closing sentence directs the agent to reuse notes in the `/memories` directory and to open documents only for the gaps.

```python
S2_TASK = (
    "Write a final synthesis comparing all eight model organisms for "
    "aging research (C. elegans, Drosophila, yeast, killifish, mouse, "
    "zebrafish, naked mole-rat, rhesus), focusing on which organisms "
    "are strongest for which kinds of questions. Use information from "
    "/memories for organisms already covered there; read source "
    "documents for any organism not yet captured."
)
```